**I assumed the subject line of a C&D should stay short and give nothing away about our game plan. Is that how the ip-legal cease-desist skill handles it?**

Yes. In the letter structure of the cease-desist skill, part of the ip-legal plugin in Anthropic's claude-for-legal repository, the Re: line of a cease-and-desist (C&D) letter is concise and does not reveal privileged strategy. The skill supplies this template:

```
Re: Unauthorized use of [MARK] (US Reg. No. [•])
```

The opening comes directly after the Re: line and identifies four things: the sender, the right being asserted, the registration if there is one, and the fact of the letter.